Can Claude traffic containing protected health information (PHI) be covered once the customer's cloud provider has a Business Associate Agreement (BAA) with it? For one beta feature on Google Cloud's Agent Platform, the answer is no. The prohibition depends on what the traffic contains, and the provider agreement creates no exception to it. The feature in question, which stores encrypted prompt and response copies in Cloud Storage buckets, is Enterprise Frontier Safeguards (EFS).